How many Claude Code sessions one engineer should run side by side depends on that engineer's capacity to review. The limit in practice is reached when a person can no longer review every stream of work properly, so a further session is justified only as long as review has not fallen behind. For someone beginning, the suggested number is two or three. The advice appears in the part on parallel sessions and subagents of Anthropic's AI-native SDLC playbook, by Louis Claxton.